**Q: I like to map out a course before I commit. How is "Claude with Amazon Bedrock" on Claude Academy divided up, and which parts are the biggest?**

The course lists these modules, in this order:

1. Course introduction: 1 lesson
2. Working with the API: 9 lessons
3. Prompt engineering: 6 lessons
4. Tool use: 13 lessons
5. Retrieval Augmented Generation: 10 lessons
6. Model Context Protocol: 12 lessons
7. Agents: 7 lessons

By lesson count, Tool use is the largest with 13, followed by Model Context Protocol with 12 and Retrieval Augmented Generation with 10. Apart from the single introductory lesson, Prompt engineering is the smallest at 6.